Lucía automates deployments for a chain of bakeries. Her job replaces a tunnel's credential and then has to write the new secret into the connector's settings, so she needs to know which part of the reply to pull out.

The Claude API's Rotate Tunnel Token endpoint, `POST /v1/tunnels/{tunnel_id}/rotate_token`, returns a `BetaTunnelToken` object, which represents a tunnel's connector token. A 200 response has this shape, shown with placeholder values:

```json
{
  "id": "id",
  "tunnel_token": "tunnel_token",
  "type": "tunnel_token"
}
```

The three fields are `id`, `tunnel_token` and `type`, and `type` is `"tunnel_token"`. Lucía reads `tunnel_token` and stores it, because a connector restarted after rotation must use the new value. The Tunnels API is in research preview, requires the `anthropic-beta: mcp-tunnels-2026-06-22` header, and may change without a deprecation period.